`HTTP 401 Unauthorized` in the tunnel client's log of a Claude Enterprise MCP tunnel calls for a new connect token. First check the token's status on the tunnel's page, which an Owner opens from **Organization settings > Tunnels** in claude.ai, then replace the connect token. If you stored a setup token or another kind of key in its place, that credential stays valid. Revoking it cuts off anything else that uses it, so check for other uses, then revoke it.